Stepping through a stack trace, a developer on a board-game rules explainer wants to read the Claude library's code in a browser and send a teammate a link to it. A web search turns up several similarly named projects, and he isn't sure which is Anthropic's.

The Anthropic Python SDK, installed with `pip install anthropic`, is hosted on GitHub in the repository `anthropics/anthropic-sdk-python`:

https://github.com/anthropics/anthropic-sdk-python

The owner name is `anthropics`, with a final "s". The same repository holds the v1 migration guide, which lists the breaking changes for anyone upgrading from a 0.x release. Before comparing the repository with his stack trace, he can run `print(anthropic.__version__)` to see which SDK version his program uses at runtime. While reading, he should remember that internals not intended or documented for external use may change in a minor version.